**Four misconceptions about old reminders in a Claude tool loop**

Turn-scoped system messages are `role: "system"` entries in the Claude Messages API with `clear_at` set to `"next_user_message"`. They are in beta and need the `mid-conversation-system-clear-at-2026-08-21` header. Agent builders who append one after each round of tool results often hold these mistaken beliefs.

**"Tool results aren't user messages, so the reminder survives them."** A `role: "user"` message counts even when it consists solely of `tool_result` blocks. Its arrival clears the reminder: the entry keeps its place in the array, but the model gets none of its text and no input tokens are charged for it, on that request or any after it.

**"After twenty rounds, Claude reads the reminder twenty times."** The model is given only the copies positioned after the final user message. The earlier ones are silent, so nothing piles up and there is no reason to delete them.

**"Deleting stale copies helps caching."** The prompt cache keeps matching from one request to the next precisely because earlier messages are left unchanged. Keeping each old reminder where it was preserves that. Caching itself is opt-in, so the request still needs a `cache_control` field, and the conversation must reach the minimum cacheable prompt length.

**"A cleared message is invisible, so removing it is harmless."** On models with preserved thinking, later thinking blocks remain valid when the conversation ahead of them is unchanged, and the cleared entry is part of that conversation. Dropping it, altering when it clears, or regenerating it with a new timestamp makes every later thinking block fail the prefix check, and the request can receive a 400 error.